**Access tokens from `org:billing_attribution` connections at revocation**

Connections approved with `org:billing_attribution`, the deprecated scope that `billing:attribution` supersedes in Claude Platform OAuth (beta), behave differently at the revocation endpoint. Sending one of their access tokens as `token` ends that token alone, and the connection continues. Ending the connection takes `connection_id` or `user_profile_id`. Even after the connection has ended, an access token from it might go on working until it expires.